**Q: Quality management covers both QA and QC, right? I want to be sure I'm reading the NIH/FDA protocol template in Anthropic's clinical-trial-protocol skill correctly.**

That's right. Section 10.1.8, Quality Assurance and Quality Control, of the template in the anthropics/healthcare GitHub repository states that quality management encompasses quality assurance (QA) and quality control (QC). It defines quality management as "the system for assessing the quality of processes within a system." The instruction to protocol writers is that Section 10.1.8 will briefly describe the trial's plans for quality management.